An administrator at a game studio wants embedded terminal commands in skills switched off for all Claude Code users. A request in team chat didn't last, because any project or developer could flip the option back in their own file.

The answer is to deploy `disableSkillShellExecution` through managed settings, the settings an organization deploys. The key stops inline shell commands in skills and custom commands from running. It can go in any settings file (user, project, local or managed), but a `true` in managed settings can't be overridden by `false` elsewhere.

```json
{
  "disableSkillShellExecution": true
}
```

With that in `managed-settings.json`, a `false` in `.claude/settings.json` or `~/.claude/settings.json` has no effect, and affected commands are replaced with `[shell command execution disabled by policy]`. Bundled skills and skills deployed through managed settings are unaffected.